**Q: I'm embedding a Zoom meeting in my web app for the first time, using the Component View. What's the bare minimum I have to pass when I join?**

Four parameters are required by `client.join()` in Zoom Meeting SDK Web Component View, the embeddable interface built on `ZoomMtgEmbedded`. The `zoom-meeting-sdk-web-component-view` skill, part of the partner-built Zoom plugin in anthropics/knowledge-work-plugins, lists them as follows:

- `signature` (string): the SDK JWT, obtained from your backend
- `sdkKey` (string): the SDK Key, also called the Client ID
- `meetingNumber` (string or number): the meeting number
- `userName` (string): the display name

```javascript
await client.join({
  signature: signature,
  sdkKey: sdkKey,
  meetingNumber: meetingNumber,
  userName: userName,
});
```

Of the four, only `meetingNumber` accepts a number as well as a string.